`file` and `directory` are the source types for filesystem marketplaces in `strictKnownMarketplaces`, Claude Code's managed plugin marketplace allowlist. Each requires a `path` field holding an absolute path, but the target differs. For `file`, it is a `marketplace.json` file. For `directory`, it is a directory that contains `.claude-plugin/marketplace.json`.

```json
{ "source": "file", "path": "/opt/acme-corp/plugins/marketplace.json" }
```

```json
{ "source": "directory", "path": "/opt/acme-corp/approved-marketplaces" }
```